**Progress cues for users while the model reasons**

Users waiting on Claude Sonnet 5.6 can be shown a running indication of its current task. The model is able to stream a short title for what it is doing, and the interface displays that title as progress. The trade-off is that the thinking summary goes away, because titles replace it. This beta capability covers Claude 4 and later models. It is called thinking titles, and the value that requests it is `display: "titles"`.